Product managers at a software company feed a dozen customer-interview transcripts into an internal research assistant built on the Claude API. The prompt template opens with the manager's question, continues with instructions and sample answers, and appends the transcripts last, because that order felt natural to write.

For inputs of 20k+ tokens, the order should be reversed. Long documents go near the top of the prompt, above the query, the instructions and the examples, and this placement improves performance across all Claude models. In tests, putting the query at the end improved response quality by up to 30 percent, especially with complex inputs made of several documents. That figure is an upper limit, not a typical gain.

```xml
<documents>
  <document index="1">
    <source>interview_01.txt</source>
    <document_content>
      {{INTERVIEW_01}}
    </document_content>
  </document>
</documents>

<instructions>Group the findings by theme.</instructions>

Which onboarding problems do customers mention most?
```